**We've never received a preservation event, but I need a test fixture for one. What does the payload look like?**

A `cmek_preserve` activity, which Access Transparency writes when Anthropic preserves content past the standard retention window, carries the same fields as an `anthropic_access` activity. Only `type` differs, so one parser handles both. Here is a sample from the Compliance API Activity Feed:

```json
{
  "id": "activity_01AbCdEfGhJkMnPqRsTuVwXy",
  "type": "cmek_preserve",
  "created_at": "2026-07-02T09:41:53.204118Z",
  "accessed_at": "2026-07-02T09:41:50.118764Z",
  "organization_id": "org_0123456789abcdefghijklmn",
  "actor": { "type": "anthropic_actor", "email_address": null },
  "resource_details": { "type": "message", "id": "msg_0ExampleExampleExample" },
  "accessor_department": "Safeguards",
  "reason_code": "policy_violation_investigation",
  "organization_uuid": "00000000-1111-2222-3333-444444444444",
  "transparency_log_leaf_index": 57
}
```

Treat `transparency_log_leaf_index` as optional. It gives the event's zero-based position in your organization's transparency log (beta) and is absent when the event has no leaf there.